**Balyasny already has an internal chat platform, so what does BAMAgent add? I'm having trouble picturing the difference.**

Charlie Flanagan, Chief AI Officer of Balyasny Asset Management, described BAMAgent, the firm's internal agent platform, as the next step beyond chat in September 2026. Chat helps people take in and synthesize information. BAMAgent carries out multi-step research and analysis that can run for hours or days, with agents working in parallel. His examples were building and maintaining a company research package, preparing for an earnings or macro event, and turning new evidence into financial scenarios.

The agent plans the work, uses approved internal systems, runs the analysis and checks its intermediate outputs. It then returns a research artifact, model or decision-support package that a person can review.